**Q: I've estimated jobs for twenty years and I don't trust hours I can't trace. In the Claude for Manufacturing plugin, I assume closed-job actuals always beat a design-based estimate?**

Not always. In the plugin's quoting chain, actuals that look like backflushed standards are flagged and never outrank the design. On traceability, every operation on the internal sheet names where its hours came from: a current routing, closed-job actuals, the design, or first principles. The sheet also shows the spread and how far two sources disagree. All of that is for your team only. Hours, ranges and the basis labels that identify each figure's origin never reach the customer's quote.